A legal-drafting product runs self-hosted Claude Managed Agents on GKE, which removed Agent Sandbox `v1alpha1` before the environment switched to `v1beta1`. The cluster now lists only `v1beta1`, the values file is edited, and the operator needs the exact commands to get sandboxes working again.

From the top directory of the server's release archive, run:

```bash
kubectl -n cma delete sandboxtemplates,sandboxwarmpools --all
kubectl -n cma delete secret -l owner=helm,name=cma
helm install cma kubernetes/chart --namespace cma -f cma-values.yaml --wait
kubectl -n cma rollout restart deployment
```

The two deletions clear the objects that Helm can't update and Helm's history, and then the sandbox chart is installed again. An environment with different names substitutes its own namespace, Helm release, values files and `--set` options. The release name also goes in `name=cma`. Afterward, update the owner references on volumes, Secrets, pods and Services from `agents.x-k8s.io/v1alpha1` to `agents.x-k8s.io/v1beta1`.